`via_full_manage`, a boolean in the `authorization_basis` of a `ccr_agent_proxy_credential_created` activity in the Compliance API, shows the scope of the permission used to create a Claude Code agent proxy credential. It is true when the actor held the organization-wide Claude Tag management permission. It is false when the actor was instead authorized for the Slack channel named in `slack_channel_id`. That channel-level authorization comes either from the per-channel `claude_tag_channel:manage` permission or, when `via_account_assignment` is true, from a direct channel-manager assignment.